**Q: Our customer table has country written about four different ways, and I suspect worse things are hiding in there. What sorts of inconsistency is `/explore-data` meant to catch?**

Your country problem is the first of five consistency checks in the `/explore-data` skill, which belongs to the data analyst plugin in Anthropic's knowledge-work-plugins GitHub repository. The skill calls it value format inconsistency: one concept represented differently, as in "USA", "US", "United States" and "us". It also tells Claude to look for these four:

- **Type inconsistency**: numbers stored as strings, or dates in various formats.
- **Referential integrity**: foreign keys that match no parent record.
- **Business rule violations**: negative quantities, end dates before start dates, or percentages > 100.
- **Cross-column consistency**: a row where status = "completed" but completed_at is null.